A crossword constructor's tool asks Claude to confirm online that each clue is still true, and it stamps a clue "checked" whenever the call returns status 200. Some stamped clues turned out to have no successful lookup behind them.

The tool uses the web search tool on the Messages API, and the Claude API answers 200 even when a search fails, for example on a rate limit. The failure is recorded in the body. In a `web_search_tool_result` block, `content` is a list after a successful search. After a failure it is one object of type `web_search_tool_result_error` carrying an `error_code`. This plain Python function reads the parsed JSON response:

```python
def failed_searches(body):
    return [
        block["content"]["error_code"]
        for block in body["content"]
        if block["type"] == "web_search_tool_result"
        and isinstance(block["content"], dict)
    ]
```

A clue should not be stamped on status alone; a non-empty return value names the searches that failed.